**Decision guide: where to look for each spawn reason**

In a Claude Code self-hosted environment (public beta on Team and Enterprise plans), the orchestrator passes `CLAUDE_RUNNER_SPAWN_REASON` to the `spawn-runner` hook, the script that starts on-demand runners. The orchestrator needs Claude Code v2.1.318 or later. The possible values are `session_created`, `no_runner_registered`, `hook_failed`, `runner_lost`, `runner_reported_failure`, `resumed`, `requeued`, `server_retry` and `prewarm`. Each reports only the most recent cause that Anthropic recorded, so earlier causes for the same session are not visible in it. This guide sorts six of them.

**Inspect your infrastructure for `runner_lost`.** The runner holding the session stopped reporting to Anthropic, deregistered, or was deleted. Candidates include a node eviction, an out-of-memory kill, a spot reclaim, and your own rollout or scale-down.

**Inspect the previous runner's log for `runner_reported_failure`.** That runner reported that the session failed on it, for example during checkout. When many sessions show the value, check the image and the repository setup.

**Act on `requeued` when it repeats.** The session returned to the queue, as happens when an Owner selects **Retry** or a blocked session gets a new message. For a session that keeps receiving it, read the error on the orchestrator's `nack session=` log lines. If the hook exited 0, read the runner's log.

**Escalate `server_retry` when it persists.** Anthropic gave up on the previous request, or on starting the session on its runner, and is retrying. Your hook did not fail. One request needs no action, but recurrence on one or many sessions goes to your Anthropic account team.

**Leave `resumed` and `prewarm` alone.** The first is a paused session that needs a runner again, such as one released under `--release-idle-session-min` that later received a message. The second is a pre-warming request with no session yet.